**From three reviewed tools to eleven**

Keyboard-only review covers three tools and lets every click through unprompted. Adding the eight mouse-button tools brings the total to eleven. For a `confirm` approval function in the Claude TypeScript SDK's computer toolset (beta) that asks a person about each name in a set called `ASK_FIRST`, the change is one line:

```typescript
const KEYBOARD = ["type", "key", "hold_key"];
const CLICKS = [
  "left_click", "right_click", "middle_click", "double_click",
  "triple_click", "left_click_drag", "left_mouse_down", "left_mouse_up"
];
// keyboard only: new Set(KEYBOARD)
const ASK_FIRST = new Set([...KEYBOARD, ...CLICKS]);
```

Python code, which defines both groups as sets, gets the same result from `KEYBOARD | CLICKS`.